A workflow run, started through the dynamic workflows feature of Claude Managed Agents (beta), handles work with many pieces better than a roster of subagents does. An agent whose roster is only `{"type": "self"}` keeps `"workflows": {"type": "enabled"}`, so its `system` prompt must say when to start a run, for example when a request needs dozens of sources read in parallel and their findings combined. One exception applies: an agent answering one question at a time that delegates its reading to copies of itself disables workflows and omits that sentence, unless the question spans hundreds of documents.